The 505(b)(2) research track (Step 2B.3b) of Anthropic's clinical-trial-protocol skill covers modified approved products, those with a new dose, route, indication or formulation. Here Claude is told to query Drugs@FDA for similar approved products and to pull out four things: the approval history for the condition or indication, the changes from the reference product that required new data, the bridging study designs used in precedent 505(b)(2) applications, and prior 505(b)(2) approvals for the same type of modification. The skill lives in the anthropics/healthcare repository on GitHub.